**`--check` as a render-free trace test**

`--check` is an option of `build-report.mjs`, the full report viewer in the claude-api skill's `/claude-api hillclimb` loop. Given a flow, it flags the common trace-format mistakes and does not render the report. Traces are the recorded eval conversations, which should be JSON lists of `{role, content}` turns.

```
build-report.mjs <flow> --check
```

The script runs with `node` or `bun`. The option is a full-viewer feature, so it is unavailable through the lite builder, `build-report-lite.mjs`.